**Blocked channel patterns** keeps Claude Tag, the Claude app for Slack, out of channels based on their names. The setting is under **Channels** on the **Advanced** tab of **Claude's access > Channels > Slack**. A healthcare organization adds the naming patterns its workspace uses for clinical or patient channels, for example `*-patient-*`. Claude won't read or respond in a matching channel even if someone invites it, except in some Enterprise Grid setups.